**Why an old Claude 1 integration gets failed requests**

An application that still targets a Claude 1 model sees its Claude API calls fail, and the Messages API reports a 404 `not_found_error`. The cause is retirement, the lifecycle stage at which Anthropic stops making a model available. For Claude 1 that stage began on November 6, 2024. Switching to another version in the family does not help, since all four IDs ended that day: `claude-1.0`, `claude-1.1`, `claude-1.2` and `claude-1.3`.